Claude Code often spawns subagents on its own to handle the tasks it is assigned, according to Anthropic's April 2026 guide. A subagent is a self-contained agent with its own context window. Users are not limited to the automatic behavior: they can direct subagent use explicitly, and they can define reusable specialists that Claude then delegates to automatically.